**Q: We run Infor M3. My understanding is that Claude for Manufacturing can pull data out of it but won't write anything back. Correct? And what do we need in order to connect?**

Correct: the plugin only reads from Infor M3, even though the M3 MCP server itself exposes writes.

To connect, add your company's Infor M3 MCP server as a custom connector in Claude's connector settings. You need the server address, which your Infor administrator gives you. The plugin's `known-systems.md` reference describes this as the company's own server, one per M3 tenant. It also tells Claude that if an Infor M3 tool call returns an error, it should tell the user and fall back to a file export.